# Status Code Field Guide: Claude Fallback After a Fast Mode Refusal

Fallback resends a refused Claude request to another model, either server-side in the Claude API or client-side through the SDK's refusal fallback middleware. An entry is one model in the fallback list. Start from the code you observed.

## 400

Three causes are specific to speed.

- *Client-side, entry has no `speed`, fallback model has no fast mode.* The middleware retried at `"fast"`. The identical entry under server-side fallback would have run at standard speed without an error. Set `speed` to `null`.
- *Server-side, entry says `"fast"`, model has no fast mode.* The error applies to the whole request, not only to that attempt.
- *Claude Models on Google Cloud (Google managed), `fast-mode-2026-02-01` beta present.* Standard-speed requests that include this beta are rejected, and the middleware's retry resends it. Remove it for client-side fallback and for your own retry code. Fast mode on that platform has no need for it.

## 429 or 529

When the client-side retry of an entry that left `speed` out hits either code at `"fast"`, the middleware makes a single further try without `speed`. An entry with an explicit `"fast"` is not downgraded this way.

## The earlier refusal comes back

With server-side fallback, a `"fast"` entry returns the previous refusal if your fast mode limit on that model is 0 or has been reached. The value means fast only under both methods, so use it only where a standard-speed answer is unacceptable.